An online furniture seller has tens of thousands of product listings to sort into categories. The data engineer in charge needs the results by morning, not within seconds, and wants to know whether waiting can lower the bill.

Batch processing on the Claude Platform runs jobs that don't need an immediate answer at half price. Anthropic's August 2026 cost guide uses a very similar example, an e-commerce company classifying its catalog overnight, and recommends moving anything that can wait to batch.

Batch discounts also stack with prompt caching, which stores content reused across requests so the model doesn't reprocess it. If every listing is sent with the same category definitions, the engineer can use both features on one job. Batch documentation is at docs.claude.com.